A recipe-planning app uses Claude with two kinds of tools: a pantry lookup that the Anthropic SDK's tool runner executes in the app, and server tools that the Claude API runs itself. When a meal plan takes too long, the developer can't tell which side spent the time, and he wants one timeline that covers both.

OpenTelemetry tracing on Claude Platform comes as SDK tracing, API tracing, or the two together, and the combination fits here. SDK tracing alone records the pantry lookup but misses server tools, and API tracing alone does the reverse. With both set up, a request's SDK spans and API spans (a span is one step, such as a tool use) appear in a single trace, and everything either kind captures is included. He does the SDK setup in code and has an admin add a destination in the Claude Console or with the Admin API.